**Zero tokens and rounding in the tres-asc845-swap-reprice-skill**

The tres-asc845-swap-reprice-skill in the TRES Finance plugin for Claude Code normally shares the difference between outflow and inflow fiat according to inflow token amounts. Two edge-case rules supplement this. If `totalInflowTokens == 0`, meaning the inflow amounts sum to zero, the difference is divided equally among the inflows. Also, the last inflow in a group is given the remainder, which absorbs rounding and makes the inflows match the outflows exactly.